A property-maintenance assistant opens a helper for each repair request during a week-long session. By Thursday only three helpers are busy, yet the developer counts 25 in the list and wonders why finished ones are still there.

In Claude Managed Agents multiagent orchestration (beta), such helpers are subagents, and each works in its own session thread, which the developer can list and stream. A thread does not close when the subagent reports. It stays available until you archive it, so the delegating agent can send a follow-up, such as a new question about a boiler repair.

A session can have at most 25 child threads at a time, and idle ones are included in that number. The fix is to archive threads for closed requests. Advisor threads and the threads of a workflow run (a background program that runs many agents) are not counted.